**What arrived on June 27, 2024**

June 27, 2024 was the release date for a way to view Anthropic API usage, billing details and rate limits. A reference answer in the evaluation set of the Claude Cookbook "Retrieval augmented generation" guide, published in July 2024, gave that date and named the three tabs that held this information: Usage, Cost and Rate Limits.